**Q: I'm nervous about running `/install-github-app` in Claude Code. Does it alter my repository right away, or do I get a chance to back out?**

You get a chance to back out. Claude Code 2.1.327 added a confirmation before `/install-github-app` changes a repository. The same release reworked the command's interface: the repository, secret and API key steps now use the standard list and keys. It also brought shorter messages, a spinner and clearer errors. On version 2.1.327, then, those three steps are operated with the standard list and keys, and the command asks you to confirm before it makes a change to the repository.